A program manager was told that she would be handling access to Claude for Government for her division, but she is unsure whether anyone actually gave her that authority. She can find out by opening the **Account** tab and reading the **Role** field, which states what she is allowed to manage.

Three roles can appear there. **User** can use Claude and administers nothing. **Owner** can manage the organization's users, seats, and settings. **Primary Owner** matches Owner, with a few additional safeguards.

If the field says User when she expected Owner, she cannot change it on that page, because the tab is read-only. The person to ask about a wrong role is her organization's owner.